The path of the Claude API's beta Get Current Organization endpoint is `/v1/organizations/me`, and its last segment, `me`, is literal text. It is not a placeholder to be replaced with an organization ID. The segment resolves to the organization associated with the authenticated API key, so a `GET` request to this path is complete without any ID in the URL.